The ip-legal plugin's `cease-desist` skill, published in Anthropic's claude-for-legal repository, has an instruction about house documents. If the practice profile's seed documents reference a cease-and-desist template or an enforcement playbook, Claude is told to read it and match its structure. The practice profile is the configuration file at `~/.claude/plugins/config/claude-for-legal/ip-legal/CLAUDE.md`, and this reading happens while the skill loads context.